**Learning why the prompt cache did not fully reuse a prefix**

When the prompt cache cannot fully reuse the prefix of an earlier request, the Claude Messages API can state the reason. The request in question is identified by `diagnostics.previous_message_id`, and the explanation is held in the `Diagnostics` object. The previous response id that supports this divergence reporting is what the request-level `DiagnosticsParam` object currently carries.